Usage and Cost Analytics API reports by project and project tag, which are in beta, are available only to Claude Enterprise organizations. They group usage and cost by claude.ai project and by the labels, called project tags, placed on those projects. A Claude Console organization can't use these reports. It still works with the Usage and Cost Analytics API, but divides its cost by workspace.